**Expired code execution containers**

An expired container is a Claude API code execution tool sandbox that has passed its limit of 30 days after creation. It can't be reused: a request that references it returns an error instead of restoring it. The remedy is to send the request again without the `container` parameter, which provides a new container. This Python SDK call omits the parameter:

```python
client = anthropic.Anthropic()
response = client.messages.create(
    model="claude-opus-5-6",
    max_tokens=4096,
    messages=[{"role": "user", "content": "Write a file with a random number and save it to '/tmp/number.txt'"}],
    tools=[{"type": "code_execution_20250825", "name": "code_execution"}],
)
```